Streaming is one way to see what a Claude Managed Agents session has done, and polling is the other. A PHP script that prefers polling asks for the session's event list and walks through it, for instance printing the type and ID of every entry. The only argument it needs is the session ID. The beta SDK method for this is `events->list()`, iterated item by item with `pagingEachItem()`.

```php
$events = $client->beta->sessions->events->list($session->id);
foreach ($events->pagingEachItem() as $event) {
    echo "{$event->type}: {$event->id}\n";
}
```